**We have an idea for a new MCP extension, and I assumed step one was writing a SEP and getting it accepted. Is that right?**

Not for the first stage. Under SEP-3392 (created 2026-09-25), a Model Context Protocol extension can enter Experimental by either of two routes, and neither lists a SEP as its entry requirement. In the first, an Extension Maintainer (a maintainer listed in the repository's `MAINTAINERS.md`) adds the extension to an `ext-<area>` repository, where its specification goes at `specification/experimental/<name>`. In the second, any Maintainer creates an `experimental-ext-` repository for it. The SEP requirement arrives at the next step, since advancing from Experimental to Beta takes an Extensions Track SEP.